`docker compose up` passes `ANTHROPIC_BASE_URL` and `ANTHROPIC_API_KEY` from the shell to the server in the self-hosted Claude Managed Agents Compose stack. The `ant` CLI needs those same two variables pointed at the local server, `http://127.0.0.1:8400`. Running the Compose command in the terminal set up for `ant` therefore makes the server call itself instead of the Claude API. Reserve one terminal for `docker compose` and open a second one for `ant`.